# Decision guide: which control limits claude.ai connectors in Claude Code?

By default, Claude Code fetches your claude.ai connectors and makes them available as MCP servers. Four controls narrow that behavior, and each fits a different need.

**You want one connector blocked and the rest kept.** Add it to `deniedMcpServers`. A `serverName` entry in this list accepts a connector's display name. Place the entry in user or managed settings, because entries there block matching servers that Claude Code loads itself. Those include the connectors that it fetches and servers from `managed-mcp.json` or `managedMcpServers`.

```json
{
  "deniedMcpServers": [
    { "serverName": "claude.ai Slack" }
  ]
}
```

**You want every fetched connector off.** Set the Boolean `disableClaudeAiConnectors`, which defaults to `false` and may go in any settings file (user, project, local or managed). It has no effect on servers that you pass explicitly with the `--mcp-config` flag.

```json
{
  "disableClaudeAiConnectors": true
}
```

**You want connectors off for a single session.** Set the environment variable `ENABLE_CLAUDEAI_MCP_SERVERS` to `false`. The variable and `disableClaudeAiConnectors` can't undo each other: once either one turns connectors off, the other can't bring them back.

**You want to turn the skills that connectors supply on or off for your organization.** An Owner uses the **Skills over MCP** switch in Organization settings > Connectors (https://claude.ai/admin-settings/connectors). The managed-only Boolean `disableDirectMcpSkills` is the wrong control here. It turns skills from MCP servers on or off for an organization, but it covers every server except claude.ai connectors.